On a Claude-powered assistant that answers questions about a game engine's API, two edits were each predicted to remove repeated reference lookups. Their authors both claim success.

| Edit | Tool calls | Cost |
|---|---|---|
| A | Fewer, as predicted | Tied with the current prompt |
| B | Unchanged | Lower |

Neither is adopted under the gates of an eval-driven cost-reduction search, where cost and mechanism (the predicted cause of the saving) must both come out right. Edit A has the right mechanism with a cost tie, which makes it an edit that didn't bite. Edit B is a cost win with the wrong mechanism, an unexplained confound that will not survive contact with production.

A winning edit would show fewer tool calls, be strictly cheaper beyond the registered margin, and keep its held-out score within the stated quality band.